**Q: I've run production workloads on the Claude API for a while, and my company now wants capacity committed to us, maybe with limits tailored to our setup. Who handles that kind of arrangement?**

Anthropic's sales team does. Custom rate limits and committed capacity for the Claude API both go through sales, so contact them directly.

That route is distinct from the ordinary request for higher limits, which you make in the Claude Console once you're using at least 50% of your current limits. It's also distinct from usage tiers, which are assigned automatically and can't be raised by a deposit or purchase. If a standard increase would cover you, use the Console; if you need custom limits or committed capacity, talk to sales.